Beekeepers log hive inspections all season in a chat app built on Claude. The app shows each answer in a bubble, and the developer reuses that same displayed string as the stored assistant turn. Server-side summarizing of old turns was switched on last week.

That storage habit conflicts with compaction, the beta Claude API feature (Fable / Mythos 5/5.1/5.2, Opus 4.6+, Sonnet 4.6+) that summarizes earlier context when input tokens reach the trigger, 150K by default. The API returns a `compaction` block inside `response.content`, and the block must be passed back on subsequent requests. A history that holds only reply text has thrown it away.

In TypeScript, the fix separates what is stored from what is shown:

```typescript
messages.push({ role: "assistant", content: response.content });

const textBlock = response.content.find(
  (b): b is Anthropic.Beta.BetaTextBlock => b.type === "text",
);
```

The history receives the whole array, and the bubble displays `textBlock?.text ?? ""`.